**Q: I've sprinkled escaping calls through my Claude eval page template wherever they seemed needed. A reviewer called that fragile. What's the intended pattern?**

Follow `build-report-lite.mjs`, the script behind the lite report. Generate your hand-written eval or hillclimb page with a script that sends every value through a single escape function, and apply it both to text and to attribute values.

Data embedded as JSON in a `<script>` block has two rules of its own. Write each `<` as `\u003c`, and put values on the page with `textContent`, never `innerHTML`:

```js
// in the generator script
const embedded = JSON.stringify(data).replace(/</g, '\\u003c');

// in the page
cell.textContent = value;
```